The timeline of paging, acknowledging and resolving for a single PagerDuty incident is read from `GET /incidents/{id}/log_entries`. An account-wide view needs a different call, one that accepts a `since`/`until` window, `team_ids[]` and `include[]`, and that can be cut down to high-level trigger/escalate/resolve entries by passing true for `is_overview`. The pagerduty-api skill in Anthropic's claude-tag-plugins repository names that call as `GET /log_entries`.